`network.allowLocalPorts` is a macOS-only setting in Anthropic Sandbox Runtime (srt). It lists the ports on `localhost` to which sandboxed commands may connect directly, and it grants no binding or accepting. Whatever listens on a listed port runs outside the sandbox, which means that a local proxy on such a port carries traffic past the allowlist.

```json
{
  "network": {
    "allowLocalPorts": [5432]
  }
}
```